**A customer set an $800 monthly cap on our live Linked billing app. Does updating our homepage knock that down to $50 during the review?**

No. When a live app's change goes to Anthropic's review, every organization that's already linked keeps its spend cap setting. That includes caps above $50 USD, such as this one, and organizations with no cap.

The testing cap rules do govern any change to a cap in that period: $50 USD is the largest amount a customer can set, and removing a cap isn't possible. Those rules end only when Anthropic approves your change, and a **Not approved** result leaves them in force. If your organization has invoiced billing, no change starts a review. Linked billing is part of the Claude Platform OAuth beta.